Claude's permissions settings, once a user turns them on, make Claude show its plan and wait for approval, according to Anthropic's product overview page. The user can redirect or stop Claude at any time. A related set of access controls limits reach: Claude is designed to work in the folders and tools the user allows, and by default it asks before permanently deleting files.